Grace keeps a cloud asset inventory in which every row is keyed by an Amazon Resource Name (ARN). Adding her team's agents, she finds several ARNs in each response and first copies the role's, which leaves five agents sharing one key.

For Claude Managed Agents on Amazon Bedrock (beta), the field she needs in the agent object is `resource_arn`. It is the ARN of the agent itself, not of an IAM role, and it never changes. The value she copied by mistake was `role_arn` inside `execution_identity`, which names the IAM role that a session can take when its create-session request names no role.

One exception affects her import job: `resource_arn` is null for an agent that was created without one. Grace keys her rows on `resource_arn`, and when it is null she falls back to `id`, the agent's unique identifier that starts with `agent_`.